In the middle of reporting season, a sell-side analyst finds that a rival has already published its fourth-quarter results while the company she covers has not. Which quarters belong in each price-to-earnings ratio? The P/E Currency Rule in the `earnings-preview-single` skill (S&P Global plugin, anthropics/financial-services) settles it.

Each company's LTM (Last Twelve Months) P/E uses that company's own most recent 4 reported quarters from `peer-eps.csv`, not a fixed calendar window applied to all. If a peer has already reported Q4 2025 while the subject company has reported only through Q3 2025, the peer's LTM EPS should include Q4 2025. The skill tells Claude to check the latest reported period for each company, take its 4 most recent periods, and note in the appendix which 4 quarters went into each P/E calculation.